**I come from APIs where an unused feature shows up as `null`. Will the Claude Enterprise Analytics API do that for products our organization hasn't touched?**

No. Each user-activity record contains per-product metric objects, such as the Office Agent or Cowork metrics, and these objects are present on every record. When your organization has no usage of a product, the object is still there and its counts are zero.

One product behaves differently. Chat and Cowork unified, which brings Cowork's features into claude.ai chat, has its fields left out of the response on deployments that do not offer it. Handle an absent `chat_cowork_unified_metrics` key for that case. Individual fields inside a metric object can still be `null`, which means the value is not available.